**Anatomy of an error `tool_result` for Claude's computer use toolset**

A locked or unavailable display means the application can't take the screenshot that Claude requested through `computer_toolset_20260801`, the computer use toolset on the Claude API. The application reports this in a `user` message:

```json
{
  "role": "user",
  "content": [
    {
      "type": "tool_result",
      "tool_use_id": "toolu_01A09q90qw90lq917835lq9",
      "toolset_name": "computer",
      "content": "Error: Failed to capture screenshot. Display may be locked or unavailable.",
      "is_error": true
    }
  ]
}
```

**`type`, `tool_use_id`, `toolset_name`.** These three are not specific to errors. Any result that answers a computer toolset call carries them, including results for actions that worked and for actions that were never run. The `tool_use_id` is the `id` of the `tool_use` block being answered, and `toolset_name` is `"computer"`.

**`is_error`.** Setting it to `true` marks the result as a failure.

**`content`.** For a failed action, this is a brief description of the problem.

The same structure serves three situations, and only the message changes. The second and third messages below are illustrations that an application might write:

| Situation | Possible `content` |
| --- | --- |
| Screenshot can't be captured | The message shown above |
| Coordinates fall outside the display bounds | "Error: (1900, 40) is outside the display." |
| Action fails to run | "Error: the key press did not execute." |

A fourth kind of result shares these fields but has set wording. When the failed action belongs to a batch, meaning several actions in one turn, the blocks after it are skipped and each is answered with the halt text:

```json
{
  "type": "tool_result",
  "tool_use_id": "toolu_01Kf7k2WpB4zQx6sC9dR3hTf",
  "toolset_name": "computer",
  "content": "Not executed: an earlier computer action in this turn failed.",
  "is_error": true
}
```